The `/review-contract` command in Anthropic's Legal Productivity Plugin accepts a contract in three forms: a file upload, a URL or pasted contract text. It asks the user for context, specifically which side they are on, the deadline and the focus areas. It then reviews the contract clause by clause against the configured playbook, the organization's record of its standard negotiating positions.

```
/review-contract
```